If the block carrying `cache_control` contains the current time or the user's new message, a Claude API request writes an entry whose prefix hash later requests will never match. Stable text earlier in that prompt doesn't help: nothing was written there, and the lookback can only locate entries that previous requests created at their own breakpoints. The fix in Claude's prompt caching is to move the cache breakpoint back to the end of the static prefix, the final block that is identical in every request.